Tomás wrote his own Python loop that starts one Claude session per claim in an investor update and stitches the answers together. He would rather have Claude write and run that coordination.

A dynamic workflow does this: Claude writes a JavaScript orchestration script, and the Claude Code runtime executes it in the background. Triggering one from the Claude Agent SDK takes two things. First, he allows the `Workflow` tool in `allowed_tools`. Second, he asks for a workflow in plain words in his prompt:

```
Use a workflow to fact-check each claim in investor_update.md against the files in sources/.
```

The subagents that the script spawns inherit the same allowlist, so it should also hold the tools they need. His install must be `claude-agent-sdk` 0.2.90 or later, which bundles Claude Code v2.1.154 or later, and the run uses more tokens than a single-agent session.